A music teacher has a few lines of notes about her teaching values but stalls when she tries to turn them into a full description of her work for an AI collaborator.

The context document exercise in Claude Academy's AI Fluency for K-12 Educators course lets the AI draw the material out. A context document is a short, reusable text that gives AI background on the educator. She opens a conversation, says she is an educator building a context document for future AI collaborations, and shares her values notes. Then she asks the AI to interview her about her role, her students, her constraints, her goals and the values she wants guiding her AI use. She keeps it conversational, and she must not include any student-identifying details in her answers.